A Go developer writing a flight-planning agent for a drone photography business stores a wind-forecast API key for the agent to use. He worries that the key could end up in a request to some unrelated host.

Claude Managed Agents (beta) keeps such keys in vaults, and each environment variable credential in a vault has two security settings:

- `injection_location`, recommended as request headers only. He writes it `InjectionLocation` in Go, as C# developers do; Java and PHP spell it `injectionLocation`.
- `networking`, recommended as `limited`, with only the hosts the key is for. Go and C# call it `Networking`.

For the forecast key, he picks request headers only and lists just the wind-forecast host. His agent runs in a cloud environment, which matters because environment variable credentials are not available with self-hosted sandboxes.